Before handing a big job to helpers, Viktor's home-made agent for a used-car listings site had him paste in a file tree by hand, and afterward he stitched the helpers' reports together himself. He wants both chores gone.

Anthropic's orchestration mode example, a Python script for the Claude API, gives both to the model. Orchestration mode is a session-level switch that grants standing consent to fan work out to parallel subagents. With it on, `claude-opus-5-6` is expected to proceed in three steps on a substantive request. It first scouts with a few bash commands. It then dispatches the Workflow tool, which runs the subtasks as subagents, without being prompted. Finally it synthesizes the subagent reports into one answer.

The scouting commands run directly on Viktor's machine with no sandbox, so he should launch the script only somewhere he is comfortable exposing.